**How Claude asks before using an app on your desktop**

Some apps reach widely across a machine, such as a terminal, Finder or File Explorer, and System Settings or Settings. When computer use in the Code tab of Claude Desktop first needs one of these, the request includes an additional warning about what approving it grants. That request is the app permission prompt, which shows up in the session when Claude first needs a given app. It states the level of control Claude would have, and the user answers with **Allow for this session** or **Deny**.